Reading, finding and searching files cover everything a concurrency reviewer does, so three tools suffice: `read`, `glob` and `grep`. Claude Managed Agents (beta) lets you grant exactly these by disabling all tools as the baseline and naming the exceptions. Written out in Python without a comprehension, the reviewer's tool entry looks like this:

```python
{"type": "agent_toolset_20260401",
 "default_config": {"enabled": False, "permission_policy": {"type": "auto"}},
 "configs": [{"name": "read", "enabled": True},
             {"name": "glob", "enabled": True},
             {"name": "grep", "enabled": True}]}
```

The baseline lives in `default_config`, the exceptions live in `configs`, and both belong to the `agent_toolset_20260401` entry in the agent's `tools` list.